A credit team weighing a company may want to know its recommended credit limit and which factors produced that recommendation. It may also want a summary of the company's financial risk, payment behavior and predictive risk indicators. Both requests can be put to Claude through D&B Finance Analytics, whose Claude marketplace listing labels them "Evaluate credit recommendation" and "Assess business risk." The team needs a license for the product.